**Q: Internal audit here. What's the example SOX testing flow in Anthropic's Finance & Accounting plugin, and what's left for me to do?**

The example in the plugin's README, found in Anthropic's anthropics/knowledge-work-plugins repository, has three steps. Two are runs of the `/sox-testing` command, used for SOX (Sarbanes-Oxley) compliance testing, on a sample quarter:

```
/sox-testing revenue-recognition 2024-Q4
/sox-testing procure-to-pay 2024-Q4
```

The first run generates revenue control testing workpapers, and the second tests procurement controls. The third step is yours: review the sample selections and document the test results. The plugin does not provide audit advice, and the README says qualified financial professionals should review all outputs before they are used in audit documentation.